A cleanup script that halts every idle agent will leave no trace on a Claude Managed Agents session where all threads are paused at the spending cap (`stop_reason: budget_reached`). The stop request goes through, yet nothing is stored, the event list gains no entry, and open dynamic workflow runs, already paused by the budget, are not ended. That accepted-and-ignored request is `user.interrupt`, shown here with the Python SDK:

```python
client.beta.sessions.events.send(
    session.id,
    events=[{"type": "user.interrupt"}],
)
```